**Troubleshooting: messages and behavior that changed in Claude Code in July 2026**

*A memory write fails with an error about MEMORY.md.* MEMORY.md is the memory index, and it has a read limit. Starting with 2.1.210 (July 14, 2026), a write that left the index over that limit produced an explicit error, where earlier versions truncated silently. Version 2.1.211 (July 15, 2026) refined the over-limit warning so that it measured loaded content only, with frontmatter and HTML comments excluded from the count.

*A warning about permission rules appears at launch.* Look for rules written as `Write(path)`, `NotebookEdit(path)` or `Glob(path)`. Version 2.1.210 added a startup warning for these three forms. Rewrite them as `Edit(path)` or `Read(path)`.

*An MCP server is listed as "not configured" in `/mcp`.* Check whether its URL is empty. Version 2.1.208 (July 14, 2026) gave servers with an empty URL this label in place of a config error.

*The `/usage` screen carries an "as of" note.* The bars are your last-known usage. Version 2.1.208 made `/usage` fall back to them when the usage endpoint is rate-limited, replacing the error screen shown before.

*A Claude in Chrome screenshot taken with `save_to_disk` leaves no file.* The option did nothing before 2.1.211. That release made it write the image to disk and return the path, and it also hardened path validation for file uploads in Claude in Chrome. Run `claude --version` and update if the installation is older than 2.1.211.